A role on Claude Platform on AWS that signs requests only with AWS SigV4 needs no extra IAM statement for API keys. One that authenticates with an API key does, because a statement scoped to a workspace ARN cannot grant that permission, even with `aws-external-anthropic:*`. The permission is the route-less action `CallWithBearerToken`, granted in its own `Allow` statement on all resources:

```json
{
  "Effect": "Allow",
  "Action": "aws-external-anthropic:CallWithBearerToken",
  "Resource": "*"
}
```